For Claude Mythos Preview, the web search tool has its own platform list, shorter than the tool's general one. Web search, which gives the model real-time web content and returns cited sources, is supported for Mythos Preview on the Claude API, on Claude Models on Google Cloud (Google managed), and on Microsoft Foundry. The Google managed platform provides only the basic version, `web_search_20250305`, without dynamic filtering.